**`computer-use` as a reserved skill name in Claude Code**

`computer-use` became a reserved skill name in Claude Code 2.1.332 on Macs that have computer use turned on. On those machines, a skill or command of the user's own that carries this name stops loading. Claude Code shows a notice at start-up telling the user to rename it.